Shared context, governance and observability are three things that one Claude marketplace listing says accompany the database queries Claude runs through its plugin. That listing also states that the plugin works in Claude dashboards. The product described this way is Blaze SQL, also written BlazeSQL, which lets Claude query systems such as SQL Server, PostgreSQL and Oracle.